**Why OneNote, Loop, and search excerpts disappear for Claude**

If Claude can't open any OneNote, Loop, or Whiteboard item through the local Microsoft 365 connector in Claude Desktop, and file or whole-mailbox searches come back without text excerpts, an administrator may have turned on label blocking. The same cause explains a blocked password-encrypted file: the connector refuses a checked item when it can't read the item's label. All of these behaviors start as soon as a list of Microsoft Purview sensitivity labels, the `sensitivityLabels` field, is in effect for the connector's entry.